**Q: We were told to design our cache breakpoints around Claude's memory tool, since it supposedly needs different handling. Does it?**

That advice is mistaken. The memory tool on the Claude API is a standard client tool, and it has no special interaction with prompt caching. In this respect it matches the text editor and bash tools.

Plan your breakpoints (the `cache_control` markers that end a cached prefix) the ordinary way. A marker on the last tool in `tools` caches the whole tool-definitions prefix, a request allows four breakpoints, and a change at one level of `tools` → `system` → `messages` invalidates that level and everything after it. The tools that do carry caching notes are others: toggling web search or web fetch, for example, invalidates the system and messages caches.